**Q: Calling `asThinking()` on every content block in the Claude Java SDK throws on some of them. I assumed it would just return null for a text block. What's the safe pattern?**

The unwrap method throws when the block is a different variant, so `asThinking()` should be guarded by its boolean partner, `isThinking()`. The other option avoids the exception altogether: `ContentBlock.thinking()` and `ContentBlock.text()` return `Optional<T>`, which you consume with `.ifPresent(...)` or `.stream().flatMap(...)`.

```java
// block is a ContentBlock from the response
block.thinking().ifPresent(t -> System.out.println(t.thinking()));

if (block.isThinking()) {
    System.out.println(block.asThinking().thinking());
}

// response is a Message
response.content().stream()
    .flatMap(b -> b.text().stream())
    .forEach(t -> System.out.println(t.text()));
```